**Q: Is there an Anthropic example of an agent that sends me a morning-style summary of Slack and GitHub without me kicking it off?**

Look at Managed Agents: Daily Brief in Anthropic's claude-quickstarts repository. It is a scheduled agent built on Claude Managed Agents. Each weekday it reads your Slack channels and your GitHub pull requests, then posts one short brief to Slack. The project also shows a deployment defined entirely as files, which you apply with the `ant apply` command. Those files cover the agent, its environment, two memory stores, a vault and the cron deployment that supplies the schedule.